**I don't control the MCP server that my Claude app connects to. What precaution is sensible before launch?**

You have two: test the integration, or pin the MCP server's tool list where pinning is supported. The advice applies to the MCP connector on every Claude model with preserved thinking, the mechanism in which replayed `thinking` blocks are checked against the conversation that came before them. The risk is a tool list that changes between requests. Claude Fable 5.2 counts that change as an edit for its thinking blocks, while Claude Fable 5.1 and Claude Opus 5.5 do not. Even on those two models, the recommendation is still to test or pin. The MCP connector documentation covers pinning under "Pin an MCP server's tool list".